An aquarium-supplies shop has an assistant that answers tank-setup questions. The owner wants one new sentence about saltwater in its instructions, and the developer worries that sending only that text will wipe the tool list and the name.

Claude Managed Agents handles this as a partial update. An agent is the stored, versioned configuration (model, system prompt, tools), and `POST /v1/agents/{id}` preserves every field missing from the request. This body replaces the system prompt and leaves `name`, `model` and `tools` untouched:

```json
{"system": "You help customers set up freshwater and saltwater tanks."}
```

The preservation rule stops at the boundary of a supplied `model` object. Its inner fields are replaced along with it, so an omitted `inference_geo` is cleared. Only `effort` is treated differently: it survives omission while the model `id` stays the same.